Gustavo, the sole maintainer of a small Claude Code plugin, has just read about caching results, tracking activity across events and reporting to outside services. His current hooks, the scripts that run on Claude Code events, are short and already do what he needs. He is unsure whether to rebuild them with these techniques.

The document that teaches them, the advanced reference (`references/advanced.md`) of the hook-development skill in the plugin-dev plugin from anthropics/claude-plugins-official, states when to use them. Its conclusion says that advanced hook patterns "enable sophisticated automation while maintaining reliability and performance" and then adds a condition: "Use these techniques when basic hooks are insufficient, but always prioritize simplicity and maintainability." By that test, Gustavo's working basic hooks can stay as they are. If a requirement appears that they cannot meet, an advanced pattern becomes appropriate, with simplicity and maintainability still taking priority.